**Shape of a capped `advisor_tool_result`**

An `advisor_tool_result` from a call that reached its cap carries `stop_reason: "max_tokens"` inside `content`:

```json
{
  "type": "advisor_tool_result",
  "tool_use_id": "srvtoolu_abc123",
  "content": {
    "type": "advisor_redacted_result",
    "encrypted_content": "...",
    "stop_reason": "max_tokens"
  }
}
```

The plaintext `advisor_result` variant reports it too, whichever advisor model is used. The signal appears only when `max_tokens` is set on the definition of the beta advisor tool (`advisor_20260301`, Claude Messages API). Use it to decide whether to raise the cap or let the executor model proceed with partial guidance.